Engineers at a warehouse robotics company ask an agent about motion planning. They want its searches confined to their own docs and to arXiv papers, yet they also paste links from anywhere and expect the agent to open them, except for one ad server. The developer worries that a single site list would force two separate agents.

One agent is enough. In Claude Managed Agents (beta header `managed-agents-2026-04-01`), domain restrictions belong to individual tools: `web_search` and `web_fetch` each carry their own list in the agent toolset's `configs`.

```python
{
    "type": "agent_toolset_20260401",
    "configs": [
        {"name": "web_search", "allowed_domains": ["docs.example.com", "arxiv.org"]},
        {"name": "web_fetch", "blocked_domains": ["ads.example.com"]},
    ],
}
```

Search reaches only those two sites, while the fetch list shuts out just `ads.example.com`. Organization settings in the Claude Console and a cloud environment's `limited` networking can still narrow both tools.